A 400 `invalid_request_error` saying the API key is not scoped to a workspace can appear when a legacy workspace key is replaced by a key scoped to the organization. Deploying such a key takes two changes: put it where the integration reads its key, typically the `ANTHROPIC_API_KEY` environment variable or a secrets manager entry, and send `anthropic-workspace-id` on Claude API requests. This Python SDK call adds the header to one request:

```python
client = Anthropic()  # reads ANTHROPIC_API_KEY

message = client.messages.create(
    model="claude-opus-5-6",
    max_tokens=1024,
    messages=[{"role": "user", "content": "Hello, Claude"}],
    extra_headers={"anthropic-workspace-id": "wrkspc_01AbCdEfGhJkLmNpQrStUvWx"},
)
```

Admin API requests refuse this header.